After a merger, a hotel group's platform engineer inherits a Java reservations backend, a C# housekeeping scheduler and a PHP guest portal, and is writing one checklist for configuring URL fetching in the agents that all three create. In Claude Managed Agents, that ability is the built-in `web_fetch` tool, adjusted through a `configs` entry on `agent_toolset_20260401`. These three SDKs build the entry from the same per-tool type, each in its own style.

Java adds it through a builder, with the settings between `builder()` and `build()`:

```java
.addConfig(BetaManagedAgentsWebFetchToolConfigParams.builder()...build())
```

C# uses an object initializer, here turning the tool off:

```csharp
new BetaManagedAgentsWebFetchToolConfigParams { Enabled = false }
```

PHP calls the static `with` method and passes a named argument:

```php
BetaManagedAgentsWebFetchToolConfigParams::with(enabled: false)
```

Any inherited code that still uses one shared config type for all tools must be rewritten this way.